The managing partner of a small litigation firm has watched associates start using AI tools with no written rules, and she wants something on paper that she can mark up. She does not want to start from a blank page.

The policy-starter skill, part of the ai-governance-legal plugin in Anthropic's claude-for-legal GitHub repository, is built for this job. It drafts a firm AI usage policy from published model policies and adapts it to the team's practice profile, the file that records the team's AI role, approved uses and existing commitments. The skill describes itself as a research-and-synthesis tool. What she gets back is a draft for attorney review and adoption, not a finished policy, so she or another lawyer still has to read it, settle the open choices and decide whether to adopt it.